**Worked example: a tool activity report for a Claude Managed Agents session (Python)**

Suppose a team wants to list every tool call from one session along with the permission evaluated for it. They fetch the events with `GET /v1/sessions/{id}/events`, a paginated list, and filter by `type`.

Type names are dotted and grouped by namespace, so calls made by the agent sit under `agent.*`, apart from `session.*`, `span.*` and `workflow_run.*`. Three types are calls:

- `agent.tool_use` is a built-in tool from `agent_toolset_20260401`, answered by `agent.tool_result`.
- `agent.mcp_tool_use` is an MCP tool, answered by `agent.mcp_tool_result`.
- `agent.custom_tool_use` is a custom tool. Its `evaluated_permission` tells the client whether to run the call and send `user.custom_tool_result`.

For the first two, `evaluated_permission` is `allow`, `ask` or `deny`. The `evaluation` field is usually present but not always, so the code reads it with `.get()`.

```python
KINDS = {
    "agent.tool_use": "built-in",
    "agent.mcp_tool_use": "mcp",
    "agent.custom_tool_use": "custom",
}

def report(events):  # events: dicts parsed from JSON
    for event in events:
        kind = KINDS.get(event["type"])
        if kind:
            print(event["id"], kind,
                  event.get("evaluated_permission"),
                  event.get("evaluation"))
```

The team also watches the live stream for their own replies. It echoes `user.tool_confirmation`, `user.custom_tool_result` and `user.tool_result`, along with `user.message`, `user.interrupt` and `user.define_outcome`. They send four confirmations and see three echoes. One known explanation is that a confirmation for a call that closed first is not echoed. The other unechoed event is a `user.interrupt` sent during a budget pause, which is accepted and ignored.